# How to isolate Claude Code sessions in an SVN project

Claude Code can give each session its own worktree, a separate working directory, so that parallel sessions don't edit the same files. It uses git for this by default. A project on SVN, Perforce, Mercurial or another system supplies its own creation and cleanup logic through two hooks, `WorktreeCreate` and `WorktreeRemove`.

**1. Add the creation hook to `settings.json`.**

```json
{
  "hooks": {
    "WorktreeCreate": [
      {
        "hooks": [
          {
            "type": "command",
            "command": "bash -c 'NAME=$(jq -r .name); DIR=\"$HOME/.claude/worktrees/$NAME\"; svn checkout https://svn.example.com/repo/trunk \"$DIR\" >&2 && echo \"$DIR\"'"
          }
        ]
      }
    ]
  }
}
```

Claude Code sends the hook JSON on stdin, and `jq -r .name` extracts the worktree name from it. The command checks out a fresh SVN working copy, redirects the checkout output to stderr with `>&2`, and echoes the directory path. Claude Code takes that printed path as the session's working directory.

**2. Pair it with a `WorktreeRemove` hook.** This second hook holds your cleanup logic for when the session ends.

**3. Start a session.**

```bash
claude --worktree feature-auth
```

**4. Use `/batch` if you need it.** The same `WorktreeCreate` hook lets the `/batch` command run outside a git repository, provided you have Claude Code v2.1.281 or later. Each `/batch` subagent publishes its change with your project's version-control commands. A subagent that can't open a pull request reports what it published instead.